An advisory firm rolling out an AI assistant across its whole organization can look at two things: whether the assistant exchanges data with existing tools, and whether it offers controls and reporting. On the Claude Marketplace, one assistant for financial advisors addresses both points, saying that it reads from and writes back to the tools a firm already runs and that it has the controls and reporting for organization-wide deployment. That assistant is Zocks.